**Q: I teach ninth-grade English. My understanding is that the decoding warning in `k12-lesson-differentiation` normally isn't meant for my plans. Correct?**

Correct, with one exception. The foundational literacy flag is a note in the ELA teacher plan warning that comprehension scaffolds will not close a decoding or fluency gap. Anthropic's `k12-lesson-differentiation` skill tells Claude to leave it out for grades 6–12 unless there is a specific signal of a late-identified reading disability. The skill's ELA reference reasons that at those grades, below-level comprehension difficulty is more likely caused by vocabulary gaps, thin background knowledge, or weak inference skills.